Whether you keep going or halt depends on which bucket a pre-existing CloudFormation stack reports. After an Enterprise Frontier Safeguards (beta) deploy with a modified `RoleDigest`, inspect the stack whose deploy succeeded. When it predates your first deploy for this Amazon S3 bucket and names a different bucket, don't touch it; just run the **Connect storage** dialog's command for your bucket. When it names the bucket you're setting up, you've modified another bucket's stack, so stop all commands and contact your Anthropic account team right away. The value to read is `BucketName`, under **Outputs**.